# Decision Guide: Which Extractor Will doc-extract Use?

The doc-extract skill in Anthropic's Claude for Healthcare plugin turns PDF, DOCX, XLSX, PPTX, RTF and plain text, markdown or HTML files into plain text. Typical inputs are binary documents such as a contract PDF or an EHR DocumentReference attachment. A few questions predict how a given file will be processed.

**Does the file have a useful extension?** Format is read from the extension. If the name lacks one, as happens with downloaded EHR attachments, pass `--content-type` with a MIME type such as `application/pdf`. An extension-less PDF is handled by the `pdftotext` fallback, since liteparse, the extractor used for PDF, DOCX, XLSX and PPTX, refuses files that have no extension.

**Has the skill's `bun install` been run?** If it has not, PDFs can still be extracted with `pdftotext -layout`, provided poppler is installed. Other binary formats require liteparse.

**Which extractor actually ran?** The JSON output answers this in its `method` field, which names the extractor that produced the text. The possible values are `liteparse`, `pdftotext`, `rtf-to-text` and `passthrough`.

**Is the format paged?** For paged formats, the `text` field contains `=== [page N] ===` markers between pages. The `pages` field is present when those markers exist, so code that reads the output should not expect it on every result.